On Free, Pro, Max and Ultra plans, the Microsoft 365 connector leaves the confirmation choice to each user. Outside "Automatically approve" mode, Claude asks by default before it uses the tools that require confirmation: sending or forwarding email, creating, changing, deleting or responding to calendar events, setting an automatic reply, and sending Teams messages. A user can choose Always allow for any of these tools, and Claude then uses that tool without asking them.